**Which AWS permissions does the SSO role need for Claude Desktop on 3P?**

*We're setting up AWS sign-in for Claude Desktop and there's a field called "AWS SSO role name." What goes in it, and what must that role be allowed to do?*

That field is the managed-configuration key `inferenceBedrockSsoRoleName`, a string available since version 1.6259.0 of Claude Desktop on 3P. Enter the IAM Identity Center permission set that lets users run Claude in the account named by `inferenceBedrockSsoAccountId`.

The permissions depend on the service. For Bedrock, the permission set needs `bedrock:InvokeModel*`. For Claude Platform on AWS, it needs three actions: `aws-external-anthropic:CreateInference`, `sts:GetWebIdentityToken` and `sts:TagGetWebIdentityToken`. The key is consent-required, so by default a value delivered by a bootstrap server waits for the user's approval.